# After a crash or update, a Linux SSH turn can resume

Following a crash or an update, as opposed to an ordinary quit by the user, a turn in an SSH remote session on a Linux host can resume at the next launch with no one opening the session. Several conditions apply, including these. The old Claude Code engine must be confirmed ended, with nothing it started still running. The session must not have been started by the host's launcher. Fewer than 24 hours must have passed since the turn first stopped, with fewer than three prior continues. This behavior belongs to Claude Desktop 6.6395.0 or later.